# Design note: holding back a model release in Claude Code

**Problem.** Entries in Claude Code's `availableModels` allowlist match by prefix by default. An organization that lists `claude-opus-5` is also admitting later releases whose IDs extend it, such as Opus 5.5, from the moment Claude Code supports them. Two managed settings can hold such a release back, and they work from opposite directions.

**Option A: name what to block.** `deniedModels` is a list of blocked models. A model on it is blocked even if the allowlist permits it, and the key functions without any allowlist.

```json
{
  "availableModels": ["opus", "sonnet"],
  "deniedModels": ["claude-opus-5-5"]
}
```

This keeps Opus and Sonnet available while blocking every spelling of Opus 5.5, including dated IDs and provider-specific IDs. Its limit is that any release not blocked by an entry stays permitted.

**Option B: name what to allow.** With `availableModelsMatch` set to `"exact"`, a model ID in `availableModels` permits the version it names and no other.

```json
{
  "availableModels": ["claude-opus-5"],
  "availableModelsMatch": "exact"
}
```

Here Opus 5.5 is no longer admitted through the `claude-opus-5` entry. Exact matching reaches the Default option of the `/model` picker only when the managed `availableModels` list names at least one model or family.

**Shared constraints.** Either key must live in managed settings, because Claude Code disregards them in any other location and shows a warning. Each requires Claude Code v2.1.283 or later. An older client ignores both, so the rollout should include `requiredMinimumVersion`, which prevents those versions from starting.